**Launcher or AWS profile: which wins over SSH in Claude Desktop on 3P?**

*I thought the AWS profile name we configured always decides how SSH Code sessions sign in. One of our hosts has a launcher too, though. Does the profile still come first?*

Not always. In Claude Desktop on 3P, the managed-configuration key `inferenceBedrockProfile` ("AWS profile name") normally makes Code sessions over SSH to a Linux or macOS host sign in with the host's AWS profile of that name. When the key `claudeCodeProcessWrapperEnabled` is on, the order changes: the host's launcher leads over that profile.

To work out which one applies on your host, check whether `claudeCodeProcessWrapperEnabled` is on in your configuration. If it is, expect the launcher to take the lead for those SSH sessions.